**Q: My cost report came back with two profiles and two ranked plans for one app with one API key. Seems like overkill?**

It most likely found two traffic classes, meaning distinct workloads. In Claude API cost optimization, an interactive path and a nightly job count as different workloads even when they share a key. A cost-per-task figure blended across them means nothing.

For that reason the split carries through the whole pass. The cost profile is built per class, the levers (the possible cost changes) are ranked per class, and each later validation runs per class. Two workloads produce two sets of results, each with a baseline of its own.